Claude Code 2.1.77 changed output token limits for two models. For Claude Opus 4.6, it increased the default maximum output token limit to 64k tokens. For both Opus 4.6 and Sonnet 4.6, it raised the upper bound to 128k tokens. The 64k default was stated for Opus 4.6, while the 128k ceiling was stated for both models.